**What format is `fingerprint` on a tunnel certificate?**

I want to compare what the Claude Admin API stored with the CA cert on my machine. Which hash is it, and how is it written?

**Answer:** In the `BetaOrganizationTunnelCertificate` object, `fingerprint` is the certificate's SHA-256 fingerprint written as a lowercase hex string, for example:

```json
"fingerprint": "9f86d081884c7d659a2feaa0c55ad015a3bf4f1b2b0b822cd15d6c15b0f00a08"
```

Compute SHA-256 on your side, and if your local tool prints uppercase hex, lowercase it before comparing the strings. You get this object from Create Tunnel Certificate, `POST /v1/organizations/tunnels/{tunnel_id}/certificates`, which registers a CA certificate for an MCP tunnel. That beta endpoint is deprecated and will be removed after a migration window, with `/v1/tunnels` on the Claude API taking its place.